A university lecture-technology engineer is adding on-screen text and a mood indicator to Zoom seminars. She needs numbers for how quickly each should respond and a method for reaching them.

The latency table in the Zoom plugin's AI Integration guide, part of Anthropic's knowledge-work-plugins repository, gives both. Latency here is the delay before a result is available.

For live captions, the target latency is under 500ms. The guide recommends streaming speech-to-text (STT) and names Deepgram and AssemblyAI as services for it.

For sentiment, the target is under 2 seconds, and the recommendation is to batch every 10-15 seconds.

The two features are therefore built differently. Her captions run through a streaming STT service to stay below half a second, while her mood indicator works on batches gathered at 10-15 second intervals.